**Decision guide: letters, notices and requests in Claude for Legal**

Anthropic's Claude for Legal plugins divide incoming and outgoing legal correspondence among ip-legal, litigation-legal and privacy-legal. The plugins produce drafts for attorney review, with explicit gates before anything is filed, sent or relied on.

| Situation | Command | What it does |
|---|---|---|
| A cease-and-desist letter is to be sent, or one has arrived | `/ip-legal:cease-desist` | It drafts the letter or triages the one received. |
| A Digital Millennium Copyright Act (DMCA) issue arises | `/ip-legal:takedown` | It handles a DMCA notice, response triage, or a §512(g) counter-notice. |
| A demand letter is being planned | `/litigation-legal:demand-intake` | It gathers parties, facts and leverage before drafting. |
| The demand letter is ready to write | `/litigation-legal:demand-draft` | It drafts with an FRE 408 (Federal Rule of Evidence 408) gate and outputs .docx. |
| A demand has come in | `/litigation-legal:demand-received` | It triages with options and a portfolio cross-check. |
| A subpoena has come in | `/litigation-legal:subpoena-triage` | It covers scope, burden, privilege and plan. |
| A legal hold needs action | `/litigation-legal:legal-hold` | It issues, refreshes, releases or reports on holds. |
| Outside counsel is due for a status request | `/litigation-legal:oc-status` | It handles the weekly status-request emails. |
| A data subject access request (DSAR) has come in | `/privacy-legal:dsar-response` | It walks through verify, locate and assess, and drafts the response. |
| A data processing agreement (DPA) needs review | `/privacy-legal:dpa-review` | It reviews the DPA and auto-detects controller versus processor. |

Direction matters differently by plugin: ip-legal uses one command for outgoing and incoming cease-and-desist letters, while litigation-legal splits demand letters across three commands.